**Q: After I run `/employment-legal:log-leave`, I just get a one-line confirmation that includes the first deadline, right?**

Right. The log-leave skill in the Employment Counsel plugin of Anthropic's claude-for-legal repository ends by having Claude confirm with a single line, following this template:

> "Logged. [Employee/Role] — [Leave type] — [Jurisdiction] — started [date]. First deadline: [what it is and when]. Leave tracker will alert automatically."

The bracketed parts are filled in with the employee or role, the leave type, the jurisdiction and the start date. The first deadline is stated both as what it is and when it falls. The line closes by noting that the leave tracker will alert automatically. This confirmation comes after the new entry has been written to the leave register file, `leave-register.yaml`.